A saved report definition can end up in more than one place, because the skill folder is often read-only in an installed runtime and the definition then has to be written beside the owner's work. Finding it on the next run means searching three locations in sequence: the skill's `saved_reports.md`, then the working directory's `report-definitions.md`, and finally whatever the owner attached. Claude receives this search order from the report-builder skill, part of Anthropic's small-business plugin.